To control the form of a reply from Claude Opus 5.6, a developer uses either system prompt instructions or structured outputs, the feature that has a response follow a schema. Code built for Claude Opus 4.1 or Claude Opus 4.5 may do this job differently, by supplying the opening of the assistant's answer as the last turn of the Messages API request. That technique is called prefill, and Claude Opus 5.6 answers such a request with a 400 error.